Reviewing a teammate's pull request, Dmitri sees retry and ping numbers for a Zoom meeting listener and can't tell whether any of them are unreasonable. One line sends a ping every second.

He can check them against the recommended ranges in the Zoom plugin's RTMS bot example. That partner-built Claude plugin describes bots that read Real-Time Media Streams over WebSockets. Its ranges are:

- Connection attempts: 3-10
- Connection retry delay: 2s-15s
- Reconnect attempts: 2-5
- Reconnect base delay: 1s-5s
- Keep-alive interval: 3s-30s

The keep-alive interval, `keepalive_interval_ms`, controls how often the bot pings the connection and defaults to 5000. The example gives 3s as the minimum per Zoom's docs, so the one-second ping falls below it. The example's own config loader enforces that floor:

```javascript
Math.max(parseInt(process.env.RTMS_KEEPALIVE_INTERVAL_MS) || 5000, 3000)
```